A signature from an authentication backend is required by the Zoom Meeting SDK for Web, so a web integration needs an auth endpoint running. Zoom publishes a sample for this purpose. After cloning it, the developer creates `.env` from `.env.example`, puts the SDK credentials in that file, and starts the server with npm.

```bash
git clone https://github.com/zoom/meetingsdk-auth-endpoint-sample --depth 1
cd meetingsdk-auth-endpoint-sample
cp .env.example .env
# Edit .env with your SDK credentials
npm install && npm run start
```

The Zoom plugin for Claude gives these steps for the repository named `meetingsdk-auth-endpoint-sample`.